Suppose a conversation began on Claude Haiku 5.5 or Claude Sonnet 5.5 and is still open when the team adopts Claude Sonnet 5.6 with a revised system prompt or tool set. Apply those revisions to new conversations only. If the open conversation has been edited or must be, either let it run to the end on its current model or have the failing thinking blocks dropped. The reason is that the Messages API prefix check, which tests for changes ahead of a returned thinking block, covers blocks from those two models as well.